A freelance developer in a small coastal town has been asked to build a booking app for a boat rental company, and she needs outside services for weather, payments and maps. She does not know which providers exist for each job, and she already works in Claude most of the day.

Jentic is a listing in the Claude marketplace, at claude.com/marketplace/plugins/jentic, made for this kind of search. Its tagline reads "Search 10,000+ APIs and get the one you need." An API is an interface through which one program calls another service, and Jentic lets a user search more than 10,000 of them from inside Claude. She opens the listing, selects "Add to Claude," and can then run her searches without leaving the conversation.